The CLI chatbot in Claude Academy's course "Building with the Claude API" consists of two main components. The first is an MCP client, which handles user interactions, meaning the user's side of the conversation. The second is a custom MCP server, which manages document operations. MCP is the Model Context Protocol, through which the two components communicate, and messages travel in both directions between them. One goal of the project's setup is that the learner can state what the client does and what the server does.